**`session.status_idle`**

`session.status_idle` is the event that an agent in Claude Managed Agents (beta) emits when it has nothing more to do. It arrives on the event stream of a session, the running agent instance that performs a task. A Python SDK application can use it to stop reading. In this loop, `stream` was opened with `client.beta.sessions.events.stream(session.id)` before the user message was sent:

```python
for event in stream:
    match event.type:
        case "session.status_idle":
            print("\n\nAgent finished.")
            break
```